A member of a Claude Team or Enterprise organization may find that they can't pick the permission mode that lets Claude proceed without stopping at each step. On those two plans, admins have the ability to disable that mode for everyone in the organization, and once they do, it isn't a choice members can make. The mode in question is **Auto**, which appears as **Automatically approve** in Cowork, the mobile apps, and admin settings.